**Q: We don't keep speeds and feeds written down, but our estimator knows ballpark numbers. If he gives those during Claude for Manufacturing setup, they count as our plant's cutting data, correct?**

They don't. The plugin's onboarding interview records an estimator's ballpark as `assumed`, never as plant data. Cutting data is captured per material and tool class as two values: surface speed (SFM) and chip load (inch per tooth). A plant that keeps this information in Autodesk Fusion can give the name of its Fusion tool library instead. Having none is acceptable too. In that case, hours worked out from a drawing are labelled as library defaults until the plant supplies its own cutting data.